`requires_action` is a stop reason carried by the idle status event of a Claude Managed Agents session. It signals that the session is waiting on the client, so the work is unfinished and the client should keep streaming. The Anthropic Java SDK tests for it with `stopReason().isRequiresAction()`. A loop over `client.beta().sessions().events().streamStreaming(session.id())` breaks on an idle event only when the stop reason is something else.

```java
if (event.isSessionStatusIdle()) {
    if (!event.asSessionStatusIdle().stopReason().isRequiresAction()) break;
}
```